**Q: I keep hearing Claude saves small firms a lot of time. Has any owner put numbers on that?**

Two people did during the first leg of Anthropic's Claude SMB Tour, and these are their own accounts. Pedro Rubio, Founder and CEO of Blackfyre GovCon in Washington, D.C., said: "What used to take me 120 hours now takes me five minutes." Cara Roellgen, Director of Strategy and Innovation at KBSO Consulting in Carmel, Indiana, spoke about scale: "I really see Claude as an equalizer for small businesses, where we can do stuff as big as a 100 person, 200 person firm now." She described her firm as at 40 people and scaling.